"Why does a restock run take so long?" asks the lead on a warehouse agent that uses the Claude API to check inventory, query suppliers and place orders. The eval log holds one duration and one token total per episode, meaning one complete run of a task. Nobody can say whether the model or the supplier lookup is responsible.

With episode totals alone, a slow tool is indistinguishable from a slow model. An agentic eval should record tokens, cost and timing per model call and per tool call, not just per episode. The team changes its runner to log an entry each time the model is called, with tokens from that response's `usage` block, and an entry each time a tool runs. The slow step then appears by name in the breakdown.